**Can sandbox code read a secret stored in a Managed Agents vault?**

*If I store a credential in a vault and the agent prints its environment variables, does the real value show up?*

It doesn't. In Claude Managed Agents (beta), vault secrets, the credentials you store in a vault, stay outside the sandbox. The details depend on the credential type.

An **environment variable credential** appears to sandbox code as a placeholder. Its use is limited by the hosts the credential allows, its injection location, and the environment's allowed hosts.

An **MCP credential** never enters the sandbox at all. It is limited to the MCP server URL that it is for.

Hiding the value does not reduce the key's permissions, so limit those at the service that issued it.